**Inclusion proof faults that `axt-verify` fails**

`axt-verify` requests inclusion proofs, which show that an event is committed in the Access Transparency transparency log (beta), and ends with exit status `1` on these faults:

- The proof request for an event that the Activity Feed served you is refused with `400`, `401`, or `403`.
- The proof comes back for a `leaf_index` other than the requested one.
- In `events FILE`, the latest checkpoint already covered the event's index when the check began, yet no proof arrives before the wait ends.

Each counts as a verification failure.